`client.organization.federation.issuers.create` in the Anthropic Python SDK registers an OIDC identity provider as a Workload Identity Federation issuer through the Admin API. For GitHub Actions, pass `https://token.actions.githubusercontent.com` as `issuer_url` and use JWKS discovery, the `jwks` type for providers that serve `/.well-known/openid-configuration` at the issuer URL. The caller needs an `org:admin` token.

```python
client = anthropic.Anthropic()

issuer = client.organization.federation.issuers.create(
    name="github-actions",
    issuer_url="https://token.actions.githubusercontent.com",
    jwks={"type": "discovery"},
)

print(f"id: {issuer.id}")
```